A developer is building a tool that drafts long grant proposals through the Claude API. Unfinished drafts are continued with Resumable Messages, a beta feature (beta header `resumption-2026-10-08`) that resumes a turn by means of a resumption token. One afternoon a resumed draft comes back looking wrong, and the developer can't explain why.

Known failures have their own fixes, which are worth ruling out first. A resuming request that fails with a 429 or 5xx error is sent again with the same token. A 400 error with a `resumption_` code in `error.details.error_code`, such as `resumption_request_changed`, has a specific correction. Repeated text on screen is handled by skipping already displayed deltas marked `replayed: true`.

For a response that remains unexpected, the developer reports it to Anthropic support by sending the request ID of that response. With Resumable Messages, the request ID is the item to send in such a report.